A hotel group wants every front-desk manager to finish a Claude Academy course and earn its badge by the end of the quarter. The Owner of the group's Team plan would rather staff worked through the lessons without Claude's help for now, but fears that blocking the help will lock people out of the training.

Turning off Claude in Academy, the organization setting on Team and Enterprise plans, doesn't do that. With it off, the organization's users lose only Claude's features in Claude Academy: Ask Claude, Chat with Claude, Visualize, Quiz me, and Knowledge checks. They can still sign in, take courses, and earn completion badges. The managers can therefore meet the deadline, and an Owner or Primary Owner can switch the setting on later, since it can be changed at any time.